**Will risk detection keep my sandbox from calling unknown hosts?**

*I believed switching it on in self-hosted Claude Managed Agents would also lock down outbound traffic and hide secrets from the agent.*

Those jobs belong to other controls. Risk detection reviews sessions daily and reports risky behavior, and you can use three controls together with it:

- The **egress gateway** limits the hosts that sandboxes can reach, which is the one you want for outbound traffic.
- **Credential vaults** keep credentials out of the agent's prompt and sandbox, which addresses your secrets concern.
- **Permission policies** decide each tool call before it runs.

Using them alongside risk detection makes sense because Claude, as the reviewer, can miss risky behavior.